A blank panel with no error message is what Zoom displays when a Zoom App's URL has not been allowed. The remedy, per the Zoom plugin's zoom-apps-sdk skill, is to register the app's URL in the Zoom Marketplace domain allowlist, which is a requirement. Two further kinds of entry also belong there: the domain `appssdk.zoom.us`, and every CDN domain from which the app loads resources.